Two credentials travel by different paths when a self-hosted machine picks up Claude Managed Agents work. The environment key is used on the host to poll the self-hosted environment, which acts as a queue of work items. A session token goes into the sandbox, delivered on stdin to the worker command `ant beta:worker run`. In the NVIDIA OpenShell quickstart from anthropics/claude-quickstarts, the token is passed by `on-work.sh`, invoked once per work item, and the polling is done by `ant beta:worker poll`, which `start.sh` launches.